**Pointing a message at a PDF I already uploaded**

*I uploaded a PDF through the Files API using the Anthropic Rust SDK and have the returned `file`. How does a message to Claude refer to it, and where do the types come from?*

Use `DocumentBlockParam::from_file_id(&file.id)`. It creates a document block, a piece of message content that refers to an uploaded document such as a PDF by its ID. `DocumentBlockParam` is imported from `anthropic::types::messages`, and so is `ContentBlockParam`, which you use for the text that goes with it:

```rust
use anthropic::types::messages::{ContentBlockParam, DocumentBlockParam};

let question = MessageParam::user([
    DocumentBlockParam::from_file_id(&file.id).into(),
    ContentBlockParam::text("Summarize this report."),
]);
```

The ID is passed by reference, as `&file.id`, where `file` is the object returned by `client.files().upload(upload).await?`.